**Harmonic's enrichment and lookup tools**

Harmonic's listing for Claude names two enrichment tools, one for companies and one for people:

```
enrich_company
enrich_person
```

It also names three lookup tools, covering companies, persons and investors:

```
get_companies_by_id
get_persons_by_id
get_investor_by_canonical
```

The two ID lookups use plural names ending in `_by_id`, while the investor lookup has a singular name ending in `_by_canonical`. All five appear among the tools on Harmonic's page in the Claude marketplace.